**Q: We already reach Claude models on Amazon Bedrock through an LLM gateway. I believe the Excel and PowerPoint add-ins can use that route rather than a Claude account. True?**

True. Organizations have two ways to access the Claude for Excel and Claude for PowerPoint add-ins. One is a Claude account. The other is to route traffic through an existing LLM (large language model) gateway to Claude models running on Amazon Bedrock, Google Cloud's Vertex AI, or Microsoft Foundry, and your Bedrock setup falls under that second option. Anthropic presents the choice as a way to "meet customers where their compliance posture already lives," and it provides a guide on using Claude for Excel and PowerPoint with an LLM gateway.